The office manager of a fire-safety inspection firm wants her field-service system linked to Claude and asks how she should prove she has access. Under the build-connector skill in Anthropic's Small Business plugin, the answer is tokens and OAuth only. The skill's model reply for ServiceTrade reads:

```
This needs a read-only API token, not your login. Create one under
Settings → API, then add it through the connector settings — don't paste it
here.
```

So the manager creates the token in the tool's own settings and enters it in the connector settings, and it never appears in the conversation. Some systems offer nothing except password authentication. In that case the skill has Claude say so plainly and let the owner decide with that knowledge. Claude is told not to work around the limitation.